**Architecture decision record: where Claude Code cost reporting will live**

**Status:** accepted.

**Context.** Our Claude Console organization reports spending through the Usage and Cost API, which is now a legacy API. Engineering leadership wants Claude Code cost broken down by person and, for automated jobs, by API key. The platform team also wants to see and adjust rate limits.

**Options for per-user cost**

1. The cost endpoint of the Usage and Cost Analytics API, which is in beta, queried with `products[]=claude_code&group_by[]=actor`.
2. The Claude Code Analytics API, which returns estimated costs per user together with productivity metrics.

**Decision**

- Per-person cost comes from option 1. Option 2 remains available for views that need productivity metrics, where the cost numbers must be labeled as estimates.
- Per-key cost comes from the same beta cost endpoint. The `products[]=claude_code` filter stays, and `api_key_id` replaces `actor` as the grouping.
- The existing legacy integration will be migrated to the Usage and Cost Analytics API, which offers more dimensions for grouping and filtering usage and cost.
- Rate limit work goes to the Rate Limits API, which reads the organization's configured limits and sets rate limits on workspaces.

**Consequences.** One endpoint answers both Claude Code questions, with only the `group_by[]` value changing. We accept a dependency on a beta API. As a separate savings item, teams will review which workloads can move to batch processing, where batch requests carry a 50 percent discount.